A sales team wants its browser research assistant moved into WhatsApp, and the engineer doing the move cannot see where new agent sessions would come from.

In the Chat SDK × Claude Managed Agents quickstart from anthropics/claude-quickstarts, the web page creates each Managed Agents session and then uses the session ID as the conversation ID. A webhook surface, where the chat platform calls the server with each message, has no browser to take that first step.

The port therefore changes two things. The handler must create a session for each new platform thread, and it must keep the mapping from thread to session, either in thread metadata or in a small table. Using the session ID as the conversation ID is a shortcut that works only on web.